**Pre-launch checklist: which links can your Claude agent fetch?**

Use this list before releasing a Messages API agent that has the web fetch tool. The tool retrieves only URLs seen earlier in the conversation, and its optional `url_sources` parameter narrows the places that count.

- [ ] **Reference links reach a user message.** An address that exists only in the system prompt is not fetchable, and neither is one that exists only in Claude's own text. Copy required system-prompt links into a user message.
- [ ] **Echoing tools are identified.** List every client-side tool (one that your application runs) that can return text Claude wrote. A code runner is the clearest case: it returns what the code prints, including any URL that Claude placed in the code. Such results count as a source by default.
- [ ] **The exclusion is wide enough.** Naming the code runner in an `"except"` filter leaves other client tools untouched, and their error messages may quote Claude's input. To remove all client tool output as a source, use `"client_tool_results": {"type": "none"}`.
- [ ] **Each key has a value that it accepts.** All three keys can be switched off with `{"type": "none"}`. Filters of type `"only"` or `"except"` belong on `client_tool_results` and `server_tool_results`. The `user_input` key takes `"all"` or `"none"` and nothing else.
- [ ] **Future tools are accounted for.** With `"except"`, anything added to `tools` later becomes a URL source. With `"only"`, it does not, since it is absent from the filter.

A filter that admits one lookup tool and no later additions looks like this:

```json
"url_sources": {
  "client_tool_results": {
    "type": "only",
    "tools": [{ "type": "tool_reference", "name": "lookup_docs" }]
  }
}
```